The telecom README in Anthropic's anthropics/commerce-agents repository describes a good merchant portal answer to a price cut that is too large. Its demo prompt asks to cut the Plus 15GB plan to $39. A good answer reads the pricing context, finds that $39 is a 22% move and past the per-change limit, and does not stage it. It offers $40 as the nearest permanent price or $39 as a date-bound promotion, along with the lines and per-line margin the plan carries.